While reading logs from a newsroom's labeling service, a developer notices that some responses identify a claude.ai project with a value beginning `chan_`. His validation code rejects the value as unexpected, and he suspects a bug.

The value is correct. claude.ai has two kinds of project: classic projects and projects in the new projects experience. For a project in the new projects experience, the `claude_project_id` field in a response from Claude Platform's project tag endpoints holds the project's `chan_` ID.

He updates the validation so that `claude_project_id` accepts `chan_` IDs, and he stores the value as that project's identifier. The project tag endpoints are in beta, with the beta header `ce-project-tags-2026-10-09`. To collect the IDs of active projects of this kind in bulk, `GET /v1/organizations/analytics/projects` in the Claude Enterprise Analytics API returns them in `project_id`.